Before merging a database change, Fatima wants to load-test her MCP server on the old and new builds and compare the numbers. Her homemade script picks calls at random, so one run happens to include more of the expensive ones and the comparison is muddy.

A scenario in the MCP Inspector (`--load-scenario <file>` in a `--load` run) avoids that, because its mix is exact, not random:

```json
[
  { "method": "tools/call", "tool": "search", "args": { "query": "mcp" }, "weight": 7 },
  { "method": "resources/read", "uri": "docs://readme", "weight": 2 },
  { "method": "prompts/get", "prompt": "summarize", "args": { "style": "short" }, "weight": 1 }
]
```

Steps are picked by smooth weighted round-robin. With weights `7:2:1`, every 10 calls start exactly 7 searches, 2 resource reads and 1 prompt request, interleaved. Two runs of the same scenario are therefore comparable.